An event planner's developer, Kofi, has an agent that breaks conference preparation into jobs, and he numbers those jobs himself with a counter. In the TypeScript Agent SDK, the `TaskCreate` tool removes the need for that: it creates a single task and returns the ID assigned to it.

Two strings are required, `subject` and `description`. The optional fields are `activeForm`, a string, and `metadata`, a `Record<string, unknown>`. A valid input:

```json
{
  "subject": "Confirm venue",
  "description": "Check the hall booking dates",
  "metadata": { "event": "spring-summit" }
}
```

In Claude Code v2.1.268 and later (SDK v0.3.268 onward), `TaskCreate` is available by default only on Claude Opus 4.7, Claude Sonnet 4.6, Claude Haiku 4.5 and earlier models, so other models need an opt-in. Setting `CLAUDE_CODE_ENABLE_TASKS=0` replaces the Task tools with `TodoWrite`.